A Claude Code session can run normally even though its transcript isn't being saved, and the cost comes afterward: you may not find that session when you use `--resume`. To flag this while you are still working, Claude Code keeps a line visible under the input box. Messages on that line about the transcript not being saved are called session saving warnings.